**Choosing between Go and Rust for a service where Claude calls tools. Will both SDKs run the tool loop for me?**

Go will, and Rust won't. The tool runner is a beta SDK helper that runs tools when Claude calls them, handles the request/response cycle and manages conversation state. Anthropic's Rust SDK doesn't have one. Rust developers use the manual tool-use loop instead, which means their own code handles the tool calls, the tool results and the conversation. The Go SDK does include the runner, as do the Python, TypeScript, C#, Java, PHP and Ruby SDKs. If your service needs human-in-the-loop approval, custom logging or conditional execution, the manual loop is the recommended approach even in SDKs that have a runner.